`audioHelper->startAudio()` is a required call in the Zoom Video SDK for Windows once a virtual mic has been set with `setExternalAudioSource()`. It triggers the virtual mic's `onMicStartSend` callback, one of the methods of the `IZoomVideoSDKVirtualAudioMic` interface. The Zoom plugin's "Send Raw Audio" example names leaving this call out as the cause of the "No Audio Output" problem.

```cpp
audioHelper->setExternalAudioSource(virtualMic);
audioHelper->startAudio();  // Required!
```